A person who runs Claude Code through a Claude Free, Pro or Max account, and who wants to know how location is handled, falls under the consumer rules. Those rules appear in the Anthropic Privacy Center article titled "Does Claude use my location?", which is written for consumer products. Someone using Claude for Work or the Anthropic API is on a commercial product and should look to Anthropic's separate coverage of those products instead.